A Claude Code cloud session runs a mod's hooks (its event handlers) when the mod's plugin reaches the cloud session. What the mod draws appears in the Claude Desktop app and at claude.ai/code, for sessions started from either one or with `claude --cloud`. The `Image` and `Client` elements don't appear, and neither do terminal-only elements. For an organization that uses the unified HIPAA configuration, cloud sessions don't show what mods draw.